An analyst at a wholesale nursery notices two identical lines for the same buyer in a sales report. He needs to know which line to remove, at what stage, and whether his product report has the same flaw.

The QuickBooks report traps file in Anthropic's Small Business plugin covers all three points. In the QuickBooks sales-by-customer summary, a customer with sub-customers gets both a parent summary row and a total row with the same figure. Skills are told to drop rows whose metadata type marks them as a total, and to do so before ranking, summing or computing concentration. The parent summary row is kept, because it is the real one.

Sales-by-product is unaffected by this double-counting, since it has no parent/child structure. It has a separate problem documented in the same file: `qbo_accounting_get_sales_by_product_summary` ignores the dates requested.